**Our Claude API chat feature has a latency target, and we care about two different delays. How should that be written up before we compare a batch of changes on our eval?**

That's the first decision rule of a measured latency search. Name the one wait you're optimizing and the percentile at which you'll read it. The other delay goes into the same rule as a limit on a second wait, and it's held to the same test you use for the quality bar.

Because you have a target, also define what "meets the target" means. One workable definition is that the point estimate comes in under the target in every pass, where a pass runs a set of configurations, interleaved with the baseline, over the same tasks.